Rapid onboarding of new products and features, plus personalized and contextual insights for customers, made up the growth and engagement strand of a digital bank's forward plans with Claude. The other two strands were expanding existing automations and applying advanced models and agentic capabilities to more intricate customer interactions. These were the three priorities that N26 set out in Anthropic's customer story.